A platform engineer at a game studio has four tickets about Claude in Slack. The art team wants Claude out of one channel. A producer wants it to act the same way throughout the studio's workspace. The IT lead wants to sign off on every channel before Claude replies there. A colleague wants the Slack configuration stored in a repository.

All four are reasons to adjust Claude Tag settings, which control whether Claude is on in Slack and how it behaves. The Claude Tag API, in beta and open only to Claude Enterprise organizations, changes those settings per channel or per workspace.

One question decides the tool. If the studio already uses Terraform, the engineer should manage Claude Tag with Terraform instead of calling the Claude Tag API directly. Otherwise, direct requests such as the Python SDK's `client.beta.organization.claude_tag.slack_channels.update` do the job.